A recipe-planning app uses one agent with no helpers, so its developer ignored everything about threads. Then a session hit its spending cap, and the log showed a thread status event that she had assumed only multi-agent setups produce.

Claude Managed Agents reports thread status transitions through four events: `session.thread_status_running`, `session.thread_status_idle`, `session.thread_status_rescheduled` and `session.thread_status_terminated`. They appear mostly in multiagent sessions. A single-agent session still has a primary thread, and that thread also emits `session.thread_status_idle` when it pauses at a session budget.

The `session.thread_status_idle` event carries `stop_reason`, which tells why the thread stopped. A single-agent client that sets a budget should therefore accept this event type without treating it as unexpected. The session-level `session.status_idle` event also covers a pause at the budget cap.